`--foundry-api-key-stdin` and `--foundry-auth-token-stdin` let the `ant` CLI read a credential for Claude in Microsoft Foundry from standard input: the first reads an API key and the second an access token. If both a key and a token are set, `ant` prefers whichever one was piped. If both come from environment variables, `ant` uses the token, the same choice Claude Code makes, and prints a note.